**Code review: a Python configuration for Claude Mythos 5.2**

A developer submitted these application constants for model routing and cost estimates:

```python
MODEL_IDS = {
    "claude_api": "claude-mythos-5-2",
    "foundry": "claude-mythos-5-2",
    "bedrock_runtime": "claude-mythos-5-2",
}
INPUT_PRICE = 8.00                      # dollars per million tokens
CACHE_READ_PRICE = INPUT_PRICE * 0.10
CACHE_WRITE_PRICE = 10.00
```

**Bedrock ID.** The Claude API and Microsoft Foundry entries are right, and `claude-mythos-5-2` is also the ID for both Claude Models on Google Cloud offerings (Google managed and Anthropic managed). Amazon Bedrock (bedrock-runtime) needs `global.anthropic.claude-mythos-5-2`.

**Cache read price.** A prompt caching read has no single rate across models. Multiplying by 0.10 gives $0.80, four times the real price of $0.20 per million tokens on Claude Mythos 5.2. The rate is 2.5% of base input for Claude Fable 5.2, Mythos 5.2, Fable 5.1 and Mythos 5.1. It is 5% for Claude Opus 5.6, Opus 5.5, Sonnet 5.6 and Sonnet 5.5. The 10% figure covers the remaining models.

**Cache write price.** One constant cannot describe two durations. Claude Mythos 5.2 bills $10 per million tokens for a 5-minute write and $16 for a 1-hour write.

The corrected version:

```python
MODEL_IDS = {
    "claude_api": "claude-mythos-5-2",
    "foundry": "claude-mythos-5-2",
    "bedrock_runtime": "global.anthropic.claude-mythos-5-2",
}
INPUT_PRICE = 8.00
CACHE_READ_PRICE = 0.20
CACHE_WRITE_5M_PRICE = 10.00
CACHE_WRITE_1H_PRICE = 16.00
```

These IDs serve only organizations verified through Anthropic's verification programs, since Claude Mythos 5.2 is limited to them.